**Claude Haiku 5.5: key numbers and a migration warning**

Claude Haiku 5.5 arrived on October 7, 2026 as Anthropic's most capable model tuned for high-volume and latency-sensitive work.

- Model ID: `claude-haiku-5-5`
- Context window: 1M tokens
- Max output: 128k tokens

Teams coming from Claude Haiku 4.5 should not assume a drop-in swap, since code written for that model can break on the newer one. Claude Haiku 5.5 also uses a tokenizer that turns the same text into more tokens.